Helen manages the office at a small architecture firm and keeps a spreadsheet of every add-on the staff connect to Claude. An architect asked to add one for finding live events, and Helen needed to record exactly which tools it brings before filling in the row.

The add-on was the Ticketmaster plugin from the Claude marketplace on claude.com. Its listing page has a "Tools" heading that names what the plugin provides, and two entries appear under it:

```
find_tickets
unified_search
```

Helen copied both identifiers as written, in lowercase with underscores. The listing gives the names only, with no description of each tool's inputs. For the purpose column she used the plugin's tagline, "Search Ticketmaster For Events And View Tickets". Her finished entry read: Ticketmaster plugin, two tools, `find_tickets` and `unified_search`.